Which AWS route to Claude lists support for an SDK helper that runs tools for a Managed Agents session's custom tool calls? Three AWS offerings support Anthropic's tool runner, all in beta and for all models. Two of them, Amazon Bedrock and Amazon Bedrock (bedrock-runtime), stop at the Messages API. The third adds Managed Agents, where the Python, TypeScript and Go SDKs provide a session tool runner. That offering is Claude Platform on AWS.